An eval earns its keep when it is run again, for instance after the next prompt rewrite or model migration of a Claude-powered app. If its inputs are production logs that have to be deleted, that later run is impossible, and a synthetic set that survives would have served better. For this reason logs are screened before anything is pulled: is deletion mandated by a retention policy, and is there PII (personally identifiable information) that a repo cannot hold? `/claude-api build-eval` describes this as confirming the logs are usable in practice rather than merely available right now.